The `beta` property of the Anthropic Python SDK's client gives access to most beta features of the Claude API. Beta features let you try new functionality and give early feedback. Using the property is one half of the setup: to enable a particular feature, you also add its beta header value to the `betas` field when creating a message. This example passes the value for context editing.

```python
client = Anthropic()

response = client.beta.messages.create(
    model="claude-opus-5-6",
    max_tokens=1024,
    messages=[{"role": "user", "content": "Hello, Claude"}],
    betas=["context-management-2025-06-27"],
)
```